`claude doctor` and `/doctor` are two ways of diagnosing a Claude Code setup. You run `claude doctor` from your shell, and it gives a read-only diagnostic of the installation. `/doctor` runs inside Claude Code as a checkup that finds and fixes setup problems. Either is worth trying when an error is unfamiliar or the suggested fix hasn't helped.